**Starting one of the commerce demos**

A freelance developer has cloned Anthropic's anthropics/commerce-agents repository to prepare a walkthrough for a travel client. The dependencies are installed and his key is in place, but he does not know how to bring a demo up, which port to open, or what to type once it loads.

One script starts any of the four example verticals, which are `retail`, `travel`, `telecom` and `entertainment`. The form is `python scripts/run_demo.py <vertical>`, so for his client he runs:

```bash
python scripts/run_demo.py travel
```

His remaining questions are answered by the README inside that vertical's folder. Every vertical's README lists its ports, gives prompts to try on both surfaces (the customer storefront and the merchant side), and describes what the vertical adds to the shared libraries. He reads the travel README first and picks his walkthrough prompts from it.